All network access is denied by default in Anthropic Sandbox Runtime (srt), so a sandboxed command needs its destinations listed. An entry can be a plain domain, which matches on any port, or a wildcard like `*.example.com`. To open just one destination port, the entry takes an optional suffix, as in `api.example.com:443` or `*.example.com:8443`. Leaving the list empty gives no network access. This allow-only pattern is configured through the array `network.allowedDomains`.